**Code review: a task board component for the email agent demo**

This review checks a TypeScript React component against the UI State and Components Specification, the design proposed for the email agent in `anthropics/claude-agent-sdk-demos` (a Claude Agent SDK demo). In that design, UI state is structured data held in the database, and components draw it.

Submitted code:

```tsx
function TaskBoard({ state }: ComponentProps<any>) {
  return <ul>{state.tasks.map((t: any) => (
    <li key={t.id} onClick={() => { t.done = true; }}>{t.title}</li>
  ))}</ul>;
}
```

**Comment 1: the component changes data.** The click handler mutates `state` directly. The architecture keeps data handling apart from presentation: actions and listeners manipulate the data, and components render it.

**Comment 2: use `onAction`.** Components are interactive by design and can trigger an action with parameters. The click should call `onAction(actionId, params)`, and the action should perform the update.

**Comment 3: the change bypasses the state system.** Auditability is one of the design's benefits, since all state changes are logged. Setting a property on a local object in the browser never changes the stored state. The action should write with `uiState.set` on its `ActionContext`.

**Comment 4: `any` discards the types.** Full TypeScript support extends through the state and component system, and `ComponentProps<T>` accepts the state's type.

Suggested revision, in which the state shape and the action ID `complete_task` are examples:

```tsx
interface TaskBoardState {
  tasks: { id: string; title: string; done: boolean }[];
}

function TaskBoard({ state, onAction }: ComponentProps<TaskBoardState>) {
  return <ul>{state.tasks.map((t) => (
    <li key={t.id} onClick={() => onAction("complete_task", { taskId: t.id })}>
      {t.title}
    </li>
  ))}</ul>;
}
```

The revised component reads typed state and hands the update to an action.